**Names and terms in Anthropic's CodeWords case study**

**Agemo.** A small software company in Europe and the maker of CodeWords. It started as an applied AI lab building an AI system that could generate back-end systems for workflow automation, and later shifted its focus to CodeWords.

**CodeWords.** An AI workflow automation platform on the Claude Platform, on which non-technical users create automations through conversational chat. Agemo is itself a user: internal automations cover its product, operations and marketing workflows, take the place of manual processes and lessen its dependence on SaaS tools.

**Cody.** The AI workflow builder in CodeWords. Agemo picked Claude for its code generation capabilities, built its agentic architecture around Claude and designed Cody to produce clean, community-adopted code aligned with Agemo's best practices, according to co-founder Osman Ramadan.

**Claude Agent SDK.** Agemo's starting point, in Ramadan's words. He said: "We're using the Claude Agent SDK as our starting point and are in active discussions with Anthropic's API team about how we can contribute our work back to benefit the broader developer community."

**François Chollet and Mike Knoop.** The inventor of Keras and a co-founder of Zapier, respectively. Agemo worked with both to develop AI reasoning capabilities before it turned to CodeWords.

**Aymeric Zhuo.** Co-founder of Agemo, a company that uses AI even to draft feature-launch emails and push code for review. "We've never been a pre-AI company," he noted. "We started in the AI phase and our product has AI at its core."